**Q: Resumed Claude turn: am I paying output rates twice for text generated before the pause?**

No. In Resumable Messages (beta), where a resuming request continues a paused turn, no output counts toward `output_tokens` twice. The earlier output does have a further cost of a different kind: whatever part of it the model sees on a resuming request is billed as input.

One case needs care. When a turn is refused and another model takes over, that model may start the refused text again. You then pay for the output of both models: what the first model wrote, and what the second model writes when it starts that text over.